**"Some messages may be missing" in Claude Code on the web**

"Some messages may be missing" is a notice that cloud and Remote Control sessions can show in Claude Code on the web. Version 2.1.336, released December 3, 2026, improved what happens while it is displayed: the page was changed to keep trying to load the messages with no click needed. The release described this as the usual behavior, not a guarantee for every case.